`gcloud auth application-default print-access-token` supplies the authentication for the sample Update a Credential request on Google Cloud (Anthropic managed). The command prints a Google access token from application default credentials, and curl places that token in the `Authorization` header where the Claude API sample puts an Anthropic API key. Update a Credential is the beta endpoint (`anthropic-beta: managed-agents-2026-04-01`) for changing a credential held in a vault.

```bash
-H "Authorization: Bearer $(gcloud auth application-default print-access-token)"
```